A security engineer updating her résumé has been selected to test Anthropic's biological safeguards and would like to mention it without breaking any agreement. The confidentiality rules of Anthropic's Model Safety Bug Bounty Program tell her what she can say. Every participant must sign a non-disclosure agreement as a condition of joining, in order to protect the Program's confidentiality. Two things may be disclosed publicly: the existence of Anthropic's Model Safety Bug Bounty Program, and her own participation as a selected participant. A résumé line saying that she was selected for the Program is therefore allowed. Any other information related to the Program, such as her findings or the names of fellow participants, needs express permission before she shares it.